`uploaded.id`, read from the result of `client.files.upload()` in the Claude API TypeScript SDK, is the handle for later work on that Files API file. It is a string in the form of `file_011CNha8iCJcU1wXNR6q4V8w`, and per-file methods such as `client.files.retrieveMetadata` and `client.files.delete` take it as their argument. SDK 0.119.0 or later is needed.

```typescript
const uploaded = await client.files.upload({
  file: await toFile(fs.createReadStream("report.pdf"), undefined, {
    type: "application/pdf",
  }),
});

const meta = await client.files.retrieveMetadata(uploaded.id);
await client.files.delete(uploaded.id);
```

`toFile` is imported from `@anthropic-ai/sdk`.